Once a minute, a hackathon-hosting platform sends a tiny test prompt to Claude to confirm that the connection is healthy. The platform passes Claude API access on to participating teams, and the ping, which names no team, comes back refused with `linked_billing_required`.

Anthropic sets a limit on some organizations that pass access on this way: they are *limited to billing customers* under Linked billing, a beta feature of Claude Platform OAuth that charges a request to a customer's own Claude organization. Every model request from such an organization has to bill a linked user profile, the record that stands for one customer. The profile goes in the `anthropic-user-profile-id` header, and the body's `billing_policy` sets `bill_to` to `user_profile`, with the beta header `user-profiles-billing-2026-10-01`. Only profiles whose `access_type` is `passthrough` qualify. Pointing the ping at an `application` profile would return the same error.